**Confirming a Managed Agents grant was meant for your authorization server**

If your authorization server's metadata gives its issuer as `https://auth.example.com`, a JWT that Anthropic signs for your server carries that exact URL and no other audience, in the form `["https://auth.example.com"]`. The claim holding this one-item array is `aud`. It appears in workload authorization grants, which let Claude Managed Agents agents obtain MCP access tokens under their own identity. Your server's issuer differs from the customer issuer, which goes in `iss`. The feature is a beta that requires requesting access.